Tropic's listing in the Claude marketplace opens its description with an argument about price information. It states: "Software + AI pricing isn't public, so searching the internet won't tell you if you're overpaying. Tropic will." The reasoning is Tropic's own, and it runs from hidden prices, to the limits of an internet search, to Tropic as the place where a buyer gets the answer.